# Code review: setup notes for a private Claude Code marketplace

A teammate proposed this shell snippet so that Claude Code's background auto-update, the unattended refresh that follows session start, keeps a private GitHub plugin marketplace current:

```bash
export GITHUB_TOKEN="<token>"
export CLAUDE_CODE_PLUGIN_KEEP_MARKETPLACE_ON_FAILURE=1
```

**Comment on line 1.** Exporting `GITHUB_TOKEN` doesn't authenticate the background check by itself, and the same goes for other providers' tokens. The check relies on the user's configured git credential helpers and never prompts. A token counts only when a helper uses it, as the `gh` CLI's helper does by reading `GH_TOKEN` and `GITHUB_TOKEN`. Have each person sign in first so that a credential for the host is stored:

```bash
gh auth login
gh auth setup-git
```

**Comment on SSH users.** The snippet ignores them. Where the remote is SSH, a key loaded in `ssh-agent` authenticates the check, so the notes should say to load the key.

**Comment on line 2.** Keep it, but describe it correctly: it doesn't supply credentials. Normally Claude Code leaves an up-to-date checkout alone, and clones the marketplace again when the check finds new commits or can't reach or authenticate to the remote. The new clone replaces the old checkout. If the clone fails, which can happen through a timeout on a large repository, the old checkout stays. This variable removes the re-clone attempt for the unreachable and unauthenticated cases, so Claude Code keeps the checkout it has and plugins run from the last synced state.

**Revised version:**

```bash
gh auth login
gh auth setup-git
export CLAUDE_CODE_PLUGIN_KEEP_MARKETPLACE_ON_FAILURE=1
```